Omitting both `thinking` and `effort` from a Claude API request hands those decisions to the model's defaults, with two cost effects. First, if the default runs thinking, the application pays for output tokens that form a hidden line item. Second, default effort differs by model, so after a model change an unset `effort` can land one level higher or one level lower than before. A cost profile looks up the current default behavior for the exact model in use, since these defaults change across releases.